**Letting Claude act as a Google Cloud service account**

When Claude Tag should act as a service account on Google Cloud through federated agent access, passing the token exchange is not enough, because impersonation comes next and needs its own grant. This check applies only to connections that name a service account. Give the federated identity a role on that account, for example `roles/iam.workloadIdentityUser`; any role qualifies as long as it allows `iam.serviceAccounts.getAccessToken`.